Terraform state for Managed Agents resources, when they are managed with the Anthropic Terraform provider (in beta), holds four kinds of content: agent system prompts, custom tool schemas, memory content, and skill files written as `content`. The `content` argument is skill file text written directly in the configuration. Terraform keeps state in plain text, and plan output shows the same values.